Programmatic tool calling, a Claude API feature, moves tool invocation inside code execution, the sandboxed environment in which code runs. Claude calls its tools from within that environment, which reduces latency and token usage in workflows that involve multiple tools. The feature first shipped as a beta on November 24, 2025. As of February 17, 2026, it was available with no beta header required.